# Decision guide: security review requests that Claude Code's plugin keys don't cover

Several requests from security reviews have no dedicated key in Claude Code's current managed settings schema. Each has a nearest control.

**Ban a single plugin from a marketplace that is otherwise allowed.** The allowlist, `strictKnownMarketplaces`, is the wrong tool, because it matches where a marketplace comes from and doesn't look at the entries inside. Use the managed `enabledPlugins` key and set that plugin to `false`:

```json
{
  "enabledPlugins": {
    "deploy-helper@your-marketplace": false
  }
}
```

**Stop developers from loading a plugin with `--plugin-dir`.** The allowlist has no say over this flag. Set `"disableSideloadFlags": true` in managed settings.

**Remove the `/plugin` command.** It can't be disabled by any key. The closest result comes from three settings used together: an allowlist that names only your marketplace, managed `enabledPlugins` entries for the plugins you supply, and `disableSideloadFlags`.

**Apply different plugin rules to different people.** There is no per-user or per-group key, so deliver separate settings to each group. The choices are a managed settings file or MDM profile per group of devices, one Claude apps gateway policy per group, or, on an Enterprise plan, server-managed settings per group. With a file or MDM profile, confirm which source applies on any device that also has an organization-wide source.

**Enforce the claude.ai plugin toggles through these keys.** The plugins page in claude.ai's **Organization settings** can't set them. Plugins that members or the organization turn on in claude.ai arrive in the CLI as synced plugins, and synced plugins have controls of their own.